# From public client to verified token: PKCE for a Claude Desktop bootstrap server

A bootstrap server is a self-hosted HTTPS endpoint that gives Claude Desktop its configuration. Organizations with an existing OIDC provider can protect it with the separate identity provider mode, enabled by the MDM keys `bootstrapUrl` and `bootstrapOidc`. Microsoft Entra ID, Okta and Ping qualify, as does any other provider that doesn't require a client secret. The app performs an OAuth authorization-code grant with PKCE in the system browser.

The client is registered as a native or public application, with a loopback redirect URI and no secret. Gateway single sign-on uses the same kind of registration, so one can serve both purposes. Entra needs an extra setting, the **Application ID URI** (App registration → **Expose an API** → **Set**, default `api://CLIENT_ID`), since the scope `CLIENT_ID/.default` won't resolve in its absence.

The server then checks the token. For Entra version 2 tokens, the issuer is `https://login.microsoftonline.com/TENANT/v2.0`, the audience is the client ID, and the signing keys (JWKS) are at `https://login.microsoftonline.com/TENANT/discovery/v2.0/keys`. For an Okta custom authorization server, the issuer is `https://YOUR_DOMAIN.okta.com/oauth2/AUTH_SERVER_ID`, the audience is the one configured on that server, and the keys are at `<issuer>/v1/keys`.

The reference Node.js handler applies the Entra values with the `jose` library:

```js
import { createRemoteJWKSet, jwtVerify } from "jose";

const JWKS = createRemoteJWKSet(
  new URL(`https://login.microsoftonline.com/${TENANT}/discovery/v2.0/keys`),
);
const { payload } = await jwtVerify(token, JWKS, {
  issuer: `https://login.microsoftonline.com/${TENANT}/v2.0`,
  audience: CLIENT_ID,
  algorithms: ["RS256"],
});
```

Two refusals are kept apart. A token that fails verification gets `401` and `{ error: "invalid_token" }`. A verified token whose `payload.roles` contains neither `cowork-user` nor `cowork-power-user` gets `403` and `{ error: "not_entitled" }`.